`client.beta.organization` in the TypeScript SDK holds the sub-resources of the Claude Admin API, which manages an Anthropic organization, and it spells the two-word ones in camelCase. API keys are under `apiKeys`, rate limit reports under `rateLimits`, service accounts under `serviceAccounts`, and customer-managed encryption key (CMEK) external keys under `externalKeys`. The accessor exists in SDK releases from August 26, 2026 on. Service account endpoints reject API keys and need an `org:admin` OAuth token.

```typescript
client.beta.organization.apiKeys
client.beta.organization.rateLimits
client.beta.organization.serviceAccounts
client.beta.organization.externalKeys
```